**Which saved agents a workflow plan can use (Anthropic Terraform provider)**

A workflow run's plan can draw on saved agents, and each of them is resolved to one specific version. The Anthropic Terraform provider (public beta) identifies such an agent with two read-only values, a String `id` and a Number `version`. These pairs are the entries of the `predefined_agents` list that the `anthropic_beta_agents` data source returns under the enabled workflows settings, at the following paths:

```text
items.multiagent.multiagent_20261001.workflows.enabled.predefined_agents.id
items.multiagent.multiagent_20261001.workflows.enabled.predefined_agents.version
```